**I swap my `tools` array per request to keep it small. Is there a better pattern?**

*Our DevOps assistant picks a different subset of tools for each turn, and our prompt cache hit rate on the Claude API is terrible.*

Swapping definitions explains the misses, because modifying tool definitions invalidates the tools, system and messages caches together. The tool search tool is the feature built for your need: it loads tools on demand without breaking the cache. Keep a small set of always-loaded tools, cached with `cache_control`, and defer the others with `defer_loading`. When Claude discovers a deferred tool, it arrives as a `tool_reference` block in the conversation history. The prefix stays untouched, so you keep the same cache hit across every turn.